**Briefing: Archera's Pricing, Operating Model and Reporting**

**What it is.** Archera presents itself as a free platform and an AWS partner. Companies use it to plan, buy and manage Reserved Instances, Savings Plans and Committed Use Discounts across AWS, Azure and Google Cloud. The company says that its aim is to help businesses understand and commit to the cloud on the best terms for them. A connector in the Claude marketplace brings the portfolio into Claude.

**What it costs.** Five capabilities are free forever, according to Archera: visibility, forecasting, planning, automation and native commitment management. The only charge is a premium on Guaranteed Commitments, which are standard cloud commitments that Archera stands behind. Two conditions limit that premium. The customer must have chosen to buy the Guaranteed Commitment, and the commitment must be saving the customer money at the time.

**Where it runs.** Archera states that all of it happens inside the customer's own cloud account, with "no account takeover, no bulk-buy, no arbitrage."

**What can be reported.** Through the connector, a user can explore daily savings, costs, premiums, rebates and total cloud spend over any range. Invoices and allocation/showback reports are available as well.

**How health is measured.** For each cloud, the connector reports the portfolio's savings rate, its coverage and its utilization. It also shows the commitments that are expiring and gives a prioritized set of next actions.